**Writing a skill that gets opened at the right time**

"Audit an Anthropic Cookbook notebook based on a rubric. Use whenever a notebook review or audit is requested." That text works as a trigger: its first sentence names the job and its second names the occasion. In Claude Managed Agents (beta `managed-agents-2026-04-01`), a model such as `claude-sonnet-5-5` compares requests with text like this to decide whether to open a skill's `SKILL.md`. For skills discovered in a GitHub repository mounted on an Anthropic-hosted `anthropic_cloud` environment, write the trigger in the frontmatter's `description` field.